**I don't know parts of my own project very well anymore. Is it true the feature-dev plugin can help me learn the code, not only add features to it?**

Yes. Among its tips, the README of the Feature Development Plugin (feature-dev), in Anthropic's `claude-plugins-official` repository, includes "Use for learning" and explains that the exploration phase teaches you about your own codebase.

That is Phase 2 of the `/feature-dev` workflow, Codebase Exploration. It launches 2-3 `code-explorer` agents in parallel, which trace execution paths through existing code and return analyses along with key files to read. Claude then reads those files and presents a summary of findings. The `code-explorer` agent can also be invoked manually, as in this README example:

```
"Launch code-explorer to trace how authentication works"
```